Monday morning, an observability engineer at a food-delivery company finds her panel of Claude Desktop coding activity flat at zero, while the panels for Cowork and Chat look normal. People are clearly still coding.

Her organization sets a `service.name` in `otlpResourceAttributes`, the managed key for telemetry resource attributes, and Claude Desktop v6.28899.2 (2026-11-19) changed what that value does. A `service.name` set there began naming Code sessions in place of `claude-code-desktop`. Dashboards that filter on the old name stop matching, which is why her panel emptied. Cowork and Chat keep the name `cowork`, so those panels were unaffected.

The repair is in the dashboard: she changes the Code filter from `claude-code-desktop` to the `service.name` in her configuration, leaving the `cowork` filters alone. Matching both names covers a period in which some devices have updated and others have not.